IronFlock's connector for Claude includes a group of tools for apps: `create_app`, `edit_app`, `delete_app`, `check_app_status`, `get_app_details`, `get_app_logs` and `get_app_repository`. A second group concerns releases and builds, and it contains `create_release`, `edit_release`, `cancel_release`, `delete_release` and `get_build`. These tools appear on the connector's listing in the Claude marketplace.